A workspace and the Amazon S3 bucket you attach to it for Enterprise Frontier Safeguards (beta) have to agree on user profile: either they share one, or neither has one. When they disagree, the Claude Admin API rejects the attach with `storage_profile_mismatch`, and the `message` gives the remedy. A separate rejection tells you that the destination for Transcripts and Safety Cases, `inference_data_privacy.transcripts_storage`, has to be included in that same request. Its code is `transcripts_storage_required`.